**What a Claude Managed Agents session receives when it works on a GitHub repository (PHP SDK)**

A session is one run of an existing agent inside an environment. In the Anthropic PHP SDK, Claude Managed Agents is a beta API reached through `$client->beta`. When the job involves GitHub, the session creation call can carry two separate attachments, each with its own secret.

The first attachment is a resource, meaning something mounted into the session for the agent to work with. A repository is an entry of type `github_repository` in the `resources` argument. Three more keys describe it: `url` identifies the repository, `mount_path` says where it appears for the session, and `authorization_token` holds a GitHub token. In the example below, `https://github.com/org/repo` is mounted at `/workspace/repo`.

The second attachment is a vault, a store of credentials. An agent can declare an MCP server, such as GitHub's, but the agent definition carries no authentication for it. The credential is kept in a vault, where a credential of type `mcp_oauth` states in `mcp_server_url` which server it belongs to. Listing the vault's ID in `vaultIDs` is what gives the session that credential.

```php
$session = $client->beta->sessions->create(
    agent: $agent->id,
    environmentID: $environment->id,
    asyncTools: ['type' => 'enabled'],
    vaultIDs: [$vault->id],
    resources: [
        [
            'type' => 'github_repository',
            'url' => 'https://github.com/org/repo',
            'mount_path' => '/workspace/repo',
            'authorization_token' => 'ghp_your_github_token',
        ],
    ],
);
```

Here `$vault` holds the GitHub MCP credential, and the token inside the resource entry belongs to the mounted repository. The remaining arguments, `agent`, `environmentID` and `asyncTools: ['type' => 'enabled']`, complete the call. The agent must already exist before this code runs, because a session refers to it by its stored ID.